Imagine a Claude-based routing service that fetches new support tickets on a schedule and feels too slow. Fetching more often addresses the slowness, but going too far might send unnecessary calls to the support ticket system. Backing off cuts those calls, yet fetching too rarely might make routing overly slow again. Both adjustments change the same thing, the pull frequency, which is the two-sided trade-off of the pull-based approach to Claude ticket routing.